A chess club's archivist wants a Java tool that puts scanned tournament bulletins in front of Claude and later tidies them up. Her first question is where the file calls are, since she expected them to be spread across several classes.

The Claude Files API covers this, and in the Claude Java SDK all of its operations hang off one accessor, `client.files()`, where `client` is the SDK client:

- `.upload(...)` sends a file.
- `.list()` lists files.
- `.retrieveMetadata(String fileId)` looks up one file's metadata.
- `.download(String fileId)` downloads a file.
- `.delete(String fileId)` removes a file.

```java
FileMetadata meta = client.files().upload(
    FileUploadParams.builder()
        .file(Paths.get("/path/to/doc.pdf"))
        .build());

client.files().list();
client.files().retrieveMetadata(meta.id());
```

The Files API is out of beta, so none of these calls carries a beta header. Calling them that way needs SDK 2.56.0 or later.